**Archiving vaults: two ways a secret survives on your server**

Archiving a vault or credential purges its secrets on the hosted Claude Managed Agents service. A self-hosted server makes no such guarantee, and a secret can remain in two cases. In the first, you use a secret manager and deletion there fails, although the archive or delete request succeeds. In the second, the secret manager retains what was deleted: AWS Secrets Manager and Azure Key Vault allow a deleted secret to be recovered until its recovery period ends.